Leila gave her deployment agent a shell and nothing else. Now she wants certain actions to pause for approval and others to appear differently on screen, but everything Claude does reaches her code as a line of command text.

Anthropic's April 2, 2026 article on agent harness design describes this tradeoff. Claude emits tool calls, and the harness, the scaffolding around the model, handles them. According to the article, Claude doesn't necessarily know an application's security boundary or UX surface. A bash tool gives Claude broad programmatic leverage, yet it gives the harness only a command string, the same shape for every action.

The remedy is to promote actions to dedicated tools, also called declarative tools. Each one gives the harness an action-specific hook with typed arguments that it can intercept, gate, render or audit. Leila would promote the actions she wants to control.